**From a tool request to a delivered result**

Executing a custom tool is your job in Claude Managed Agents (beta). The `agent.custom_tool_use` event supplies the tool's name and input. If the call is allowed, run it and send back `{"type": "user.custom_tool_result", "custom_tool_use_id": event.id, "content": [{"type": "text", "text": ...}]}`. Confirmation events take the same event ID under a different key, `tool_use_id`, so don't reuse that key for results. The result's key is `custom_tool_use_id` (Java `customToolUseId`, PHP `customToolUseID`, C# and Go `CustomToolUseID`).